"Continue without mailbox access" lets a Claude for Outlook user work with Claude on the open email while waiting for the Microsoft 365 administrator to approve or grant access. The other features, such as triage, search, and free/busy lookups, stay off until the administrator acts. After continuing, the user can select the warning button in the row with the + button at the message box. It offers the same link or request for the administrator, and Retry for after they act.